A Linux deployment target and a PostgreSQL database are the two named pieces of infrastructure behind Anthropic's self-hosted control plane for Claude Code. The service itself is one stateless container, and it is hosted on the customer's infrastructure with the database backing it. This one-container design belongs to the Claude apps gateway, introduced for Amazon Bedrock and Google Cloud on June 29, 2026.